**Tunnel OAuth configuration**, once on, keeps a Claude Enterprise MCP tunnel connector's OAuth URLs in the connector itself. Switching that connector to split metadata, where Claude reads tunnel hostnames from the edited authorization server and MCP server documents, takes an Owner. The Owner removes the connector and adds it again with the setting off. Members have to connect again after this change, so tell them before the Owner starts.